**Q: Didn't the Heppner case rule that anything done with AI loses privilege? Our partners are nervous about letting associates use Claude because of it.**

The holding was narrower than that. As Anthropic describes it in its June 2026 guidance on Claude for legal work (not legal advice), *United States v. Heppner* (S.D.N.Y. Feb. 2026) concerned a criminal defendant who used a consumer AI account on his own, with no involvement from his lawyers. The court held that this use wasn't privileged work product, and it relied on two things: the consumer privacy terms and the lack of attorney direction.

The decision did not address lawyers working with enterprise tools. Its citations to *United States v. Adlman* and *United States v. Kovel* left open that an enterprise-level AI used at an attorney's direction may be privileged.